**Claude Tag version set to Legacy (disabled)**

**Legacy (disabled)** is a value of the **Claude Tag version** setting, which exists for Slack channels and for workspaces. When a channel or its workspace is set to it, Claude answers a channel mention with a notice that "The legacy Claude in Slack bot is retired effective October 5, 2026 and no longer responds in channels" and doesn't do what it was asked. The workspace is still paired with the Claude organization; the version setting is what triggers the notice.